**Q: Which numbers should I write down before fixing preserved-thinking breaks? We already have an eval score.**

Record two numbers on the same test slice before making any fix. The first is the share of conversations with at least one prefix break, where an edit to `system`, `tools` or earlier `messages` invalidates later `thinking` blocks on a model with preserved thinking such as Claude Fable 5.2. The second is the turn at which each conversation first breaks. Count conversations, since one stale block fails again on every later Claude API request that replays it and inflates per-request totals. Note your eval score too, but treat it as a clean baseline only if those runs received no 400s from the check.